The morning after IT pointed the company's Office AI assistant at its own cloud, a marketing coordinator opens PowerPoint and sees a different list of past chats. She files a ticket saying that her conversations were erased.

The support agent can tell her that storage was not wiped. In Claude for M365, swapping the standard manifest for the custom third-party manifest, or the reverse, leaves storage intact. Both are served from `https://pivot.claude.ai` and use the same store on her device.

What changed is the history list. The swap changes the connection mode, and a change of connection mode is an identity change. Chat history is scoped to one user, one organization, and one Office app, so a new identity brings up a different list. Administrators planning this swap in either direction should tell users to expect a changed history list.